**Design note: tools and network reach for a Managed Agents agent**

This note records where a Python team configures each control for a Claude Managed Agents reviewer. The agent, created with `client.beta.agents.create`, takes its instructions from `system` and accepts built-in and custom tools side by side in `tools`.

```python
agent = client.beta.agents.create(
    name="Code Reviewer",
    model="claude-opus-5-6",
    system="You are a senior code reviewer.",
    tools=[
        {"type": "agent_toolset_20260401",
         "default_config": {"permission_policy": {"type": "auto"}},
         "configs": [{"name": "web_fetch", "enabled": False},
                     {"name": "web_search", "enabled": False}]},
        {"type": "custom",
         "name": "run_tests",
         "description": "Run the test suite",
         "input_schema": {
             "type": "object",
             "properties": {"test_path": {"type": "string", "description": "Path to test file"}},
             "required": ["test_path"]},
         "permission_policy": {"type": "auto"}},
    ],
)
```

**Permission policy placement.** The two entries put the same setting in different places. For `agent_toolset_20260401` it is nested under `default_config`. For the custom `run_tests` tool, `permission_policy` sits at the top level of the entry, beside `name` and `input_schema`. Under `auto`, a call can pause for approval.

**Per-tool switches.** The toolset's `configs` list names single tools and turns them off. Reviewing code as described here needs no web access, so `web_fetch` and `web_search` are disabled.

**Network mode.** Networking is set on the environment. The alternative to `limited` is `unrestricted`, meant for jobs whose sites can't be enumerated beforehand. It opens outbound traffic for the whole sandbox, well beyond the web tools, and a team that accepts it should keep sensitive files and secrets out of that sandbox. The reviewer has no unlisted sites to read, so it stays on `limited`.